**Q: I'm new to administering Claude Tag, and I'd like to control which hosts our sessions can send requests to. Is there an API call for that, and does it cover every kind of request?**

The call is Create Bundle Domain. In the Claude Tag API, a Bundle holds Plugins, repositories, credentials, and domains, and a Bundle Domain allows or blocks requests in the sessions that can use that Bundle. You create one like this:

```
POST /v1/organizations/claude_tag/bundles/{bundle_id}/domains
```

It does not cover everything. In an Anthropic-hosted environment, a Bundle Domain does not apply to Claude's fetch tool, and it does not apply to API requests and Git operations on GitHub. In that environment, those requests fall outside whatever the Bundle Domain allows or blocks.